**Editing review: an internal wiki entry on Compliance API coverage**

A colleague drafted four sentences about the Claude Compliance API. Each one overstates coverage, and the corrections follow.

*Draft: "The Compliance API returns data for everything our organization does with Claude."*
Split this in two. The Activity Feed surfaces administrative and resource events organization-wide. The content endpoints, which cover chats, files, projects, project attachments, and local and remote session transcripts, serve Claude Enterprise data only.

*Draft: "We can pull the prompts that our backend sends to the Claude API."*
Incorrect when the backend authenticates with an API key. Prompt text and model responses from those workloads are excluded, as are prompts and responses from Claude Console. Mention the exception: a flagged message returned by the Safety Cases API.

*Draft: "All Claude Code usage shows up as session transcripts."*
List what falls outside. Usage authenticated with a Claude Console Developer API key is not included, nor is usage run through any cloud platform. Claude Code cloud sessions, which execute on cloud infrastructure and not on the user's machine, are also excluded, unless the session belongs to a project in the new projects experience. In that case the remote session endpoints return it.

*Draft: "Anything in scope can be fetched whenever we want."*
Add the time dimension. Content removed by the organization's retention policy cannot be returned afterward. Content hard-deleted through the Compliance API is also unavailable, because that deletion is permanent and has no recovery window.